A recipe app sends one shared tool list to several Claude models. The list includes `web_search_20260209`. Requests to some models succeed, while requests to another come back with a validation error telling the developer to set `allowed_callers`.

The difference is programmatic tool calling, in which a tool is called from inside a code execution container. The `allowed_callers` field on a Claude API tool controls whether calls come directly from Claude, from such a container, or from both. The `_20260209` versions of web search and web fetch default to the container route alone. On a model without programmatic tool calling support, these versions therefore need direct calls to be set explicitly, and the API refuses the request otherwise.

The developer adds the field for those models:

```json
{
  "type": "web_search_20260209",
  "name": "web_search",
  "allowed_callers": ["direct"]
}
```

The same requirement holds for the `_20260209` version of web fetch.